A developer at a publishing house is hand-writing typed classes for an integration with Claude. She has found two nearly identical objects with the same on/off flag and wonders whether one class can serve for both.

The two objects in the Claude Messages API are `CitationsConfig` and `CitationsConfigParam`. Each has a single boolean field named `enabled`, but they declare it differently. In `CitationsConfig`, `enabled` is a boolean with a default of `false`. In `CitationsConfigParam`, `enabled` is an optional boolean, so the field may be left out.

Her classes should keep that difference: a boolean defaulting to `false` in the first and an optional boolean in the second. A `CitationsConfigParam` with the flag switched on looks like this:

```json
{ "enabled": true }
```